# Case study: one research assistant, two Claude Opus generations

A company runs the same Messages API research assistant in two deployments. The older one uses `claude-opus-4-8` and the newer one `claude-opus-5`. Both use the advisor tool, a beta feature in which the executor model gets advice from a second model, the advisor. Both are moving to Claude Fable 5.2.

**What the deployments share.** Their token prices match. Claude Opus 4.8 and Claude Opus 5 each cost $5 USD per million input tokens and $25 USD per million output tokens, with prompt cache reads at $0.50 USD per million. One comparison against Claude Fable 5.2's $8 USD, $40 USD and $0.20 USD covers both.

**The newer deployment.** Its Claude Opus 5 executor consults Claude Fable 5.1, one of several advisors it accepts, as is Claude Opus 5. Neither pairing survives the move. With Claude Fable 5.2 as executor, any advisor other than `claude-fable-5-2` or `claude-mythos-5-2` produces a 400 error, so the team changes the executor's and the advisor's `model` values in one commit.

**The older deployment.** It needs that same advisor change, because code on Claude Opus 4.8 goes through all the Claude Opus 5 migration steps, with `claude-opus-4-8` as the ID being replaced. The changes particular to Claude Opus 4.8 come first and take precedence if the two sets of guidance differ. One of them matters here. This deployment pairs with a Claude Opus 4.8 advisor and displays its plaintext advice, but the advisors Claude Fable 5.2 accepts return advice encrypted in an `advisor_redacted_result` block. The team removes the display feature.

A deployment on a Claude Opus model older than Claude Opus 4.8 would have required further steps beyond these.